Anthropic program approvals, including approval for the Cyber Verification Program, belong to the end customer who was approved. A platform through which that customer uses Claude does not own the approval. The platform does have a duty, though: when the customer uses the program through your platform, a Claude Platform user profile is required. That profile is the record that lets Anthropic tell the customer's requests apart from yours and from other customers'.